A Model Context Protocol (MCP) server that declares support for serving Agent Skills takes on two methods and may add one more. It has to enumerate its skills, which is the job of `skills/list`, and it has to return a single skill's entry by URI, which is the job of `skills/get`. Listing the direct children of a directory resource is left to the server's choice, through `resources/directory/read`. These three methods are the ones defined by the Skills Extension in SEP-2640 (created 2026-04-23), a Final proposal preserved as a historical record.